Voice commands in a smart-kitchen app need snappy replies, so its developer routinely switches reasoning off. Pointing the same code at Claude Mythos Preview produces only rejections.

Claude Mythos Preview always thinks, and there is no way to disable thinking on it. A Claude API request that sends `"thinking": {"type": "disabled"}` to this model gets a 400 `invalid_request_error`. Swapping in `"between_tools"` won't help either, because only Claude Sonnet 5.5 accepts that type.

For Claude Mythos Preview, the request should leave out `thinking` entirely and lower the level in `output_config.effort`. If the app truly needs answers with no thinking, it has to use a model that allows that, such as Claude Haiku 5.5, which takes `{"type": "disabled"}` at `high` effort or lower.